**Confused about who does what in Claude's TypeScript SDK. Is `zodOutputFormat()` the thing that validates the reply?**

No, validation belongs to `client.messages.parse()`. Structured outputs, which make Claude's response follow your schema, use two functions in TypeScript:

1. `zodOutputFormat()`, imported from `@anthropic-ai/sdk/helpers/zod`, transforms your Zod schema for `output_config.format`.
2. `client.messages.parse()` validates Claude's reply and returns the parsed result.

```typescript
import { z } from "zod";
import { zodOutputFormat } from "@anthropic-ai/sdk/helpers/zod";

const ReviewSchema = z.object({ product: z.string(), positive: z.boolean() });
const client = new Anthropic();

const response = await client.messages.parse({
  model: "claude-opus-5-6",
  max_tokens: 1024,
  messages: [{ role: "user", content: "Review: I love this kettle." }],
  output_config: { format: zodOutputFormat(ReviewSchema) }
});
console.log(response.parsed_output);
```

You write no parsing code of your own, because `response.parsed_output` arrives typed to match `ReviewSchema`.